**How many tools a conversation can define inline**

Two numbers bound the inline tool definition beta (`inline-tools-2026-09-15`) on the Claude Messages API: 10,000 and 4 MB, which is 4,194,304 bytes. The count of 10,000 caps available deferred tools, and separately caps available tools defined after the first user message, each checked after any message. The 4 MB size caps the combined definitions sent after the first user message that remain available after any message, and it also caps the rendered tool text. Going over any of the four returns status 400 with `error.details.error_code` set to `available_tools_limit_exceeded`.